Your orchestrator can make an authenticated call on an agent's behalf in Claude Managed Agents (beta), keeping the secret on your side and opening no public endpoint. This helps wherever vault credentials don't fit, for example on a self-hosted sandbox, which does not yet support `environment_variable` credentials. The agent asks through an allowed `agent.custom_tool_use` event, and the orchestrator, holding the credential already, runs the call and answers with `user.custom_tool_result` on the same authenticated event stream. The sandbox never sees the secret. To set this up, register a custom tool.